Ingrid is designing a confirmation screen that appears after someone halts a memory-reorganization job. She expected a bare "OK" from the server and wonders whether there is enough in the reply to fill a details view.

There is. A successful (200) Cancel a Dream request to the Claude API, `POST /v1/dreams/{dream_id}/cancel`, returns the whole `BetaDream` object, which describes the asynchronous job. Its `type` is `"dream"`, and it carries:

- identifiers: `id`, `session_id`
- timestamps: `created_at`, `ended_at`, `archived_at`
- `status`, `usage` and `error` (with `message` and `type`)
- `inputs`, `instructions`, `model` (with `id` and `speed`), `output_behavior` and `outputs`

Two cautions apply to her screen. `usage` can keep changing after the response, and the Dreams API is in research preview, so these shapes may change without a deprecation period.